**Error logs, process env and tool confirmation in the Claude Code SDK**

Three SDK capabilities reached Claude Code on July 23, 2025. Capturing error logging came with version 1.0.55. Setting env for the process that the SDK spawns came with version 1.0.59. Confirming the use of a tool also arrived in 1.0.59, delivered as a callback named `canUseTool`, and the notes for version 1.0.68 on August 4, 2025 listed support for that callback again.